**Worked example: a timesheet question with the Techpool plugin**

Consider a company that runs its field service operations in Techpool and wants its technicians to reach that account from Claude. The Techpool plugin in the Claude marketplace is listed for this purpose, and the example below follows what its listing describes.

**Step 1: the admin installs the plugin.** According to the listing, one installation by the company's admin is enough for every technician to have it.

**Step 2: the company gets two components.** One is the Techpool connector, which connects to mcp.techpool.tech. The other is the skill called "techpool", meant for working in a company's Techpool account through the Techpool MCP server.

**Step 3: a technician asks a question.** Suppose a technician asks about the hours on a timesheet. The skill's description says to use it when the user asks about "timesheets and hours", so this request falls within its stated topics.

**Step 4: other requests are checked against the same description.** A question about a service report also matches, because the description names "field work reports or service reports". So does a question about technicians, which the description lists as well. These are the topics shown on the listing before the description is cut short with an ellipsis.